# How to Configure a stdio MCP Server in a Claude Code Plugin

A stdio server is a Model Context Protocol (MCP) server that Claude Code runs as a local child process, communicating over standard input and output. These steps follow the mcp-integration reference in the plugin-dev plugin.

**1. Name the program to run.** Give the server a key, then set `command` and `args`. None of the reference's stdio examples includes a `type` field. Paths should be absolute or start from `${CLAUDE_PLUGIN_ROOT}`.

**2. Add variables if the server needs them.** The `env` object is optional. The reference advises passing configuration through `args` or `env` and not through stdin.

```json
{
  "my-server": {
    "command": "${CLAUDE_PLUGIN_ROOT}/servers/custom-server",
    "args": ["--config", "${CLAUDE_PLUGIN_ROOT}/config.json"],
    "env": {
      "API_KEY": "${MY_API_KEY}",
      "LOG_LEVEL": "debug",
      "DATABASE_URL": "${DB_URL}"
    }
  }
}
```

**3. For an NPM package, launch it with npx.** The package name goes in `args`.

```json
{
  "filesystem": {
    "command": "npx",
    "args": ["-y", "@modelcontextprotocol/server-filesystem", "/path"]
  }
}
```

**4. For a Python server, set `PYTHONUNBUFFERED`.** The reference lists this among its best practices and gives it the value `"1"`.

```json
{
  "python-server": {
    "command": "python",
    "args": ["-m", "my_mcp_server"],
    "env": {
      "PYTHONUNBUFFERED": "1"
    }
  }
}
```

**5. Review the server's own behavior.** Log output belongs on stderr, because stdout is kept for the MCP protocol. The reference also recommends handling server crashes gracefully.